On her first day with an aquarium's exhibit-label project, a contractor has the Claude API's terminal tool installed, a Claude Console account, and a browser open. What she lacks is any idea of how to connect the tool to that account.

One command does it. In `ant`, the command-line tool for the Claude API, the browser sign-in is:

```bash
ant auth login
```

This opens a browser-based OAuth flow against the Claude Console. When the flow completes, `ant` stores the resulting credentials locally on her machine, and the CLI uses them when it calls the API, for example in `ant messages create`. The flow depends on a browser. A host without one uses a different authentication option, such as an API key or Workload Identity Federation. If she signs in inside WSL on Windows, her code should run inside WSL too.